`/hookify`, the hookify plugin's rule-creation command, handles its input in two ways. When arguments are provided, the command tells Claude to treat them as the user's specific instructions, and still to analyze the last 10-15 user messages for additional context and for examples of the behavior happening. When the arguments are empty, Claude is told to launch the conversation-analyzer agent, which scans user prompts for frustration signals and returns structured findings.